Between the connector and the private MCP server, a tunneled request has to be decrypted, have its target IP checked against an allowed range, and be forwarded. In MCP tunnels on Claude Platform, now in research preview, one container does all three. It receives traffic from cloudflared on `localhost:8080`, ends the inner TLS session opened with Anthropic's back end, and routes the request upstream. The reply goes back by the same path, reversed. That container is Anthropic's proxy.